To give a TypeScript MCP (Model Context Protocol) tool a typed result, two changes are made: the registration describes the output fields with Zod, and the handler hands back the object alongside its JSON text. In a weather tool that takes a city and reports a numeric temperature and a conditions string, the registration passed to `server.registerTool(...)` gains this line next to `inputSchema`:

```typescript
outputSchema: { temp: z.number(), conditions: z.string() },
```

The handler's return value then takes this form:

```typescript
{ content: [{ type: "text", text: JSON.stringify(data) }], structuredContent: data }
```

This is the `get_weather` pattern from the `build-mcp-server` skill's tool-design reference in the `mcp-server-dev` plugin.